**Something between approving everything and approving nothing**

*Hi all! Clicking approve on every tool call is wearing me out, but letting my agent run anything unchecked feels reckless. Does Claude Managed Agents have a middle option?*

Yes, and it's called `auto`. Claude Managed Agents (beta) has three permission policy types:

| Policy | What happens to a tool call |
| --- | --- |
| `always_allow` | It runs with no check. |
| `always_ask` | It waits until you approve it. |
| `auto` | The server determines whether to allow it, deny it, or ask you. |

The two extremes you describe correspond to `always_ask` and `always_allow`. Under `auto`, a call may run without reaching you, may be denied, or may still come to you for a decision. A policy is written as an object with a `type`:

```python
"permission_policy": {"type": "auto"}
```